**New to sales tooling here. What does the Klue plugin for Claude actually cover? Only competitor info?**

It covers more than competitors. According to its listing in the Claude marketplace, the Klue plugin provides competitive research for Klue in the form of grounded seller guidance, meaning guidance aimed at people who sell. The listing names six subjects for that guidance: competitors, positioning, objections, win/loss, buyer feedback and deals. A seller's question about an objection or about buyer feedback therefore falls within the described scope just as a question about a competitor does. The plugin, which is made by Klue, also comes with a connection to Klue's MCP.